`npm run dev` and `npm run build` are the default scripts of the Claude Customer Support Agent quickstart. The first runs the full app and the second builds it, in each case with both the left and right sidebars included. The project's `package.json` also provides `npm run dev:full`, which is the same as `npm run dev`, and `npm run build:full`, which is the same as `npm run build`.

```bash
npm run dev
npm run build
```